**Pointing a plugin's MCP server at the right directory**

A Model Context Protocol (MCP) server bundled in a Claude Code plugin may need three locations. Files installed with the plugin are reached through `${CLAUDE_PLUGIN_ROOT}`. State that persists belongs under `${CLAUDE_PLUGIN_DATA}`. The stable project root is `${CLAUDE_PROJECT_DIR}`. These path placeholders are substituted in fields that depend on the transport: `url`, `headers` and `headersHelper` on `http`, `sse` and `ws` servers, and `command`, `args` and `env` on `stdio` servers.

```json
{
  "command": "${CLAUDE_PLUGIN_ROOT}/servers/api-server",
  "args": ["--port", "8080"]
}
```